`/eval-builder` can help a team build an eval set from its own pull requests (PRs). An eval set is a group of test cases that define correct results for that team. The command was in beta as of December 17, 2026, when Anthropic's article "The path to an AI-native SDLC" mentioned it in its guidance on building a small eval set.

```
/eval-builder
```